Sofía, a technical writer, is documenting an integration her team has added to Claude. She has covered test suites and runs, and she wants an exact inventory of the remaining tool names so that her internal guide spells them correctly.

Her team uses the MCPJam connector, which connects Claude to MCPJam projects for testing MCP servers. Its tools named for goals, swarms, personas and insights include:

```
create_goal
archive_goal
cancel_goal_run
create_swarm
archive_swarm
cancel_swarm_run_insights
create_persona
cancel_study_insights
```

Goals account for three of these names: `create_goal`, `archive_goal` and `cancel_goal_run`. Swarms also account for three, namely `create_swarm`, `archive_swarm` and `cancel_swarm_run_insights`. The last two are `create_persona` and `cancel_study_insights`. Sofía can note in her guide that using the connector requires an MCPJam account and access to a project.